People who installed Claude Code through Homebrew or WinGet can have it execute the package manager's upgrade command itself, in the background, once a newer release is out. Installations made with any other package manager don't get this behavior: the upgrade command is still displayed but not run. The environment variable that turns it on is `CLAUDE_CODE_PACKAGE_MANAGER_AUTO_UPDATE` with the value `1`, shown here in Windows PowerShell:

```powershell
$env:CLAUDE_CODE_PACKAGE_MANAGER_AUTO_UPDATE = "1"
claude
```